**Quick list: what won't Anthropic handle if we self-host sandboxes?**

*Briefing my team on Claude Managed Agents tomorrow, and I want the gaps on one slide.*

With self-hosted sandboxes in Managed Agents (beta), Anthropic cannot do five things for you:

1. **Know your key leaked.** It can detect anomalous usage but can't know `ANTHROPIC_ENVIRONMENT_KEY`, the environment service key, was compromised.
2. **Verify your worker build.** It doesn't inspect your image or runtime.
3. **Isolate tools inside your sandbox.** Its security boundary stops at the sandbox.
4. **Enforce a permission policy against code on the worker's host.** A policy decides whether the model's tool call runs; host code, including the agent's `bash` commands, can reach a custom tool's code or credentials directly.
5. **Enforce data retention in your environment.** Session content leaves Anthropic's data lifecycle controls on reaching your worker.